Vercel's Chat SDK is described in the README of Anthropic's chat-sdk quickstart (`managed-agents/chat-sdk` in anthropics/claude-quickstarts) as a universal chat layer: one type-safe handler and 15+ adapters, from Slack and Teams to Discord and WhatsApp. The quickstart itself uses the web adapter. As a result there is no chat platform to register with, which means no Slack or WhatsApp app, no webhook to verify and no tunnel. Anthropic auth is the only credential the demo needs.